**"Coding is no longer the constraint: scaling DevEx to teams and agents at Spotify"**

This is the title of a Code with Claude session given in London by Niklas Gustavsson, Spotify's Chief Architect & VP of Engineering. DevEx in the title is short for developer experience. Gustavsson's talk covered the bets Spotify is making on developer experience for agents, drawing on how the company built Honk, its background coding agent. The session page on claude.com offers a recording.